**Compromised LiteLLM releases**

LiteLLM, a third-party proxy usable as the gateway for the Claude for M365 Office add-ins, had three PyPI versions containing credential-stealing malware: 1.82.7, 1.82.8, and 1.107.0. Never install them. Its Docker images tagged `v1.107.0`, `latest`, `main-latest`, and `main-stable` also pointed to a compromised image for part of October 21, 2026. Treat a system as compromised if it installed such a version, or pulled or started such an image that day. Run nothing else there until you follow LiteLLM's steps for the March 2026 or October 2026 incident, including rotating every credential the system could reach.